**Why an API key can't invite members to a Claude Console organization**

A script that invites members to a Claude Console organization with an API key is, by default, no longer able to do so. Invitations count as a sensitive action, and API keys lost default access to that class of action. The change behind this is the January 7, 2027 update that blocks sensitive actions for API keys by default.